The staff screen at an airport lost-and-found desk should display only the AI matchers that are working or resting. At present the code downloads every worker in the session and throws away the rest in a loop.

Claude Managed Agents (beta) can apply the filter in the request. Each matcher is a session thread, and listing a session's threads returns threads of every status when no filter is given. Adding the `statuses[]` parameter limits the result to chosen statuses. The parameter is repeated once for each status wanted:

```
?statuses[]=running&statuses[]=idle
```

That query returns running threads and idle threads only, which replaces the discard loop. A screen showing just the active matchers would pass `statuses[]` a single time with `running`. For an end-of-shift overview of all threads, the developer leaves `statuses[]` out.